**I write Python and manage most of my projects with Poetry. Am I right that `/new-sdk-app` can start a project that way too?**

Yes. For a Python Claude Agent SDK project, the `/new-sdk-app` command in the agent-sdk-dev plugin gives Claude two ways to initialize: create a `requirements.txt`, or run Poetry's initializer.

```bash
poetry init
```

Additional configuration files are optional for Python, and Claude creates them only if they are needed. The starter file is `main.py`, containing a basic query example with proper imports and basic error handling. Claude is also told to write it with up-to-date syntax and patterns from the latest SDK version. You can state your Poetry preference when Claude confirms the tooling with you.